Lucía maintains a review screen that shows editors the grading criteria applied to each piece an agent writes. In testing, the criteria always came back as text, even when they had been supplied as a file, and she is tempted to delete the code that handles files.

She should keep it. In Managed Agents on the Claude API, the criteria appear in the `rubric` field of the `user.define_outcome` event, which echoes the client's definition of what the agent should produce. The beta List Events endpoint, `GET /v1/sessions/{session_id}/events`, returns this event. `rubric` says how to grade the outcome and has two variants: a file rubric (`BetaManagedAgentsFileRubric`) and a text rubric (`BetaManagedAgentsTextRubric`).

File rubrics are currently resolved to their text content, which explains what Lucía saw. That describes present behavior only, and clients should handle both variants.